Rust differs from C#, Go, Java and PHP among the SDKs for the Claude API: it has no tool runner at all. Client-side compaction, which summarizes a conversation and replaces its history through `compaction_control`, runs inside a tool runner, so the Rust SDK cannot support it. Rust developers should use server-side compaction at a token threshold, where the work takes place on Anthropic's servers.